**Someone told me Claude Code stops reading CLAUDE.md after 200 lines or 25KB. Do I need to cut mine down to that?**

That load limit belongs to a different file. The 200-line / 25KB cutoff covers only `MEMORY.md`, the index of auto memory, which holds the notes Claude writes itself. CLAUDE.md, the instruction file that you write, has its own threshold: Claude Code skips it if it is larger than 4 MiB. Path-scoped rules and CLAUDE.md files in subdirectories fall under a separate, smaller per-file limit. Trimming can still help for another reason, since CLAUDE.md files over 200 lines use more context and may reduce adherence.